Product, Process and Performance are the three parts shared by two competencies of the AI Fluency Framework on Claude Academy: Description and Discernment. Product concerns the output, Process concerns how Claude approaches the task, and Performance concerns how Claude behaves in the collaboration. Description uses the three parts to state what a person wants from Claude, while Discernment uses the same three to evaluate what the person received.